As soon as it boots, a bakery's order kiosk asks Claude to write the day's greeting, and only afterward loads the module that sets up monitoring. The developer wants that opening call recorded along with the rest.

The sequence has to be reversed. With the Anthropic TypeScript SDK, OpenTelemetry tracing depends on a tracer provider, the object through which spans (timed records of operations) are produced. Register it before the first SDK call that should be traced, for example with `trace.setGlobalTracerProvider` from `@opentelemetry/api`:

```typescript
trace.setGlobalTracerProvider(provider); // first

const client = new Anthropic();
const message = await client.messages.create({
  model: "claude-opus-5-6",
  max_tokens: 1024,
  messages: [{ role: "user", content: "Write today's bakery greeting" }],
});
```

For the kiosk, this means moving the registration to the top of the startup path, ahead of the greeting request. `provider` is a `TracerProvider` from `@opentelemetry/sdk-trace`.